"Just set her up so she gets paid," a restaurant owner tells Claude after choosing a new line cook. He is busy and would like it done without further questions.

The hiring-screener skill in Anthropic's Small Business plugin tells Claude never to create a payroll record automatically. It hands a new hire off to the `payroll-prep` skill and Gusto with six values: legal name, start date, pay rate and basis, classification (employee or contractor, exempt or non-exempt), work location, and pay schedule. Claude shows those values, gets an explicit yes from the owner on each one, and only then hands off.

The skill's reason is that wage, classification and start date carry legal and tax consequences, and a misclassification is expensive to unwind months later. The restaurant owner therefore confirms all six before anything is created.